An onboarding questionnaire is being drafted for a manufacturing quality-report tool. Its first customer has three plants and will pay for Claude usage itself. The vendor can't tell from outside whether that means one customer record or three.

In Linked billing, in beta on the Claude API, the record is a user profile, and it links to whichever Claude organization the customer selects when approving the OAuth app. The questionnaire should therefore ask how the customer's teams use Claude organizations:

- If the plants share one Claude organization, the vendor uses one profile for all of them.
- If each plant has its own Claude organization, the vendor uses one profile for each organization.

The mapping should be decided before the first customer is linked, because within one app each organization links to only one profile and each profile to only one organization.